**First time using Microsoft Foundry. I want Claude Opus 5.6 and keep reading about a hosting choice. Which one do I pick?**

For this model there is nothing to choose. Microsoft Foundry has two hosting options for Claude, called Hosted on Anthropic and Hosted on Azure, but Claude Opus 5.6 comes with only the first. Your Foundry deployment of Opus 5.6 has to be Hosted on Anthropic. The choice you've been reading about depends on the model: Claude Sonnet 5.6, for instance, is offered on Foundry with both options. If a setup plan you inherited assumes Hosted on Azure, it doesn't fit Claude Opus 5.6.